Every staging environment for a parcel-locker app is rebuilt from scripts, and its developer hopes the link between Claude and the cluster's MCP server can be created during the install, with no manual step.

The Anthropic Helm chart for MCP tunnels on Claude Platform (research preview, access by request) can do that, but only with programmatic access, where the chart's setup component authenticates through Workload Identity Federation. In that mode, an empty ID in `values.yaml` makes the setup hook create a tunnel during install:

```yaml
tunnel:
  id: ""
```

Putting a `tnl_...` ID in `tunnel.id` attaches the chart to an existing tunnel made in the Claude Console. Manual provisioning offers no automatic creation. It always begins with a Console-created tunnel, and the developer would also need that tunnel's token and its tunnel domain.